**Q: I'm new to running a team with agents on it. When Anthropic says it "works in public," what does it concretely do?**

Anthropic's June 24, 2026 article "Building effective human-agent teams" names four practices. The company chooses a handful of security boundaries and creates workspaces and document sharing settings that match each one. New communication channels default to public within the organization, and decisions land in channels, docs and meeting notes every time. Artifacts and meeting notes are written so agents can find them, since agents are now a primary consumer of team documentation. Finally, AI gets access to the tools and information it needs for its job. Anthropic cautions that defaulting information to internally public can require cultural shifts, but says the difference between teams with context and those without is too stark to ignore.